**Q: I'm new to TRES Finance. Can a shared ledger link show only the transactions that somebody has written a note on?**

Yes. The tres-ledger-link skill, part of the TRES Finance plugin for Claude Code, builds dashboard URLs for the Transactions tab of the ledger, and it handles notes with the `commentContains` parameter. Setting it to `1` shows transactions that have notes, and `-1` shows those with no notes. The value `0` means show all, so the parameter is omitted in that case. Any text string searches the content of the notes instead, and it is URL-encoded like every other value.

A link to transactions that have notes looks like this:

```
https://<subdomain>.tres.finance/ledger?commentContains=1
```